# Provisioning and operating Claude apps gateway on Cloud Run

Claude apps gateway is a container that signs in Claude Code users, stores session state in Cloud SQL for PostgreSQL, and passes model requests to Google Cloud's Agent Platform. Reference assets that automate its Cloud Run deployment live in the `anthropics/claude-code` GitHub repository, under `examples/gateway/gcp`. They are offered as working examples for review and adaptation, and none of them is a supported production artifact.

The assets provide two provisioning routes. The script `setup.sh` is idempotent and uses `gcloud` to walk the whole Cloud Run path, beginning with enabling APIs and ending with the first deploy. The `terraform/` directory expresses that deployment as infrastructure-as-code for a greenfield environment and proceeds in three stages: a targeted apply creates the Artifact Registry repo, the image is built and pushed, and a full apply follows. Two further files, `gateway.yaml.example` and a `Dockerfile` for the distroless runtime image, are equally valid on GKE.

Once deployed, the service depends on a private route to its database. A boot that ends in a Postgres connection timeout means the service is detached from the VPC or Cloud SQL lacks a private IP there. The remedy has two halves: `--network` and `--subnet` on the deploy give the service Direct VPC egress, and the Cloud SQL instance is created with `--no-assign-ip` and `--network` set to that same VPC.

The front end's request timeout matters as well. Streaming responses that stop after a fixed duration have hit it. Cloud Run defaults to 300 seconds, and deploying with `--timeout=3600` raises the limit. On GKE the load balancer backend service behind the Ingress defaults to 30 seconds, and the fix is a BackendConfig with a raised `timeoutSec` attached to the gateway Service.